**Design note: error handling in a library that sits in front of the Claude API**

This note sets policy for a shared library that carries other developers' requests to Claude models with preserved thinking, such as Claude Fable 5.2 and Claude Sonnet 5.5. On these models, altering the system prompt, tools or an earlier message can invalidate later thinking. The request then fails the prefix check and can get a 400 error.

**Avoid rewriting.** Anything the library edits becomes a change to someone else's history. It therefore relays the `anthropic-beta` header and `thinking.block_binding` exactly as received. It also leaves mid-conversation instructions like this one in their place in `messages`:

```json
{
  "role": "system",
  "content": "Plan mode is off. You can edit files."
}
```

Merging that message into the top-level `system` field would make the conversation's existing thinking invalid.

**Surface the error.** Developers who use the library might have no view of its rewrites and no means of undoing them. For that reason the 400 error is never concealed from them.

**Disclose recovery.** Where the library does rescue a failing request, it tells the caller so. A rescued request doesn't clean up the caller's history, which still contains the change.

**Verify before release.** The test suite sets `prefix_mismatch_behavior` to `"error"`. With that value, all models with preserved thinking return the error, so the tests behave as a strict check whichever of them they target.